**How to report organization-shared skill usage by RBAC group or by member**

These steps use the Claude API's Get Skill Usage endpoint, which requires a Claude Enterprise plan and an API key with the `read:analytics` scope.

**1. Filter by share status and group by RBAC group.**

```bash
curl -g "https://api.anthropic.com/v1/organizations/analytics/skills?date=2026-07-01&filter[]=share_status:organization&group_by[]=rbac_group_id" \
    -H 'anthropic-version: 2026-10-21' \
    -H "Authorization: Bearer $ANTHROPIC_API_KEY"
```

The `share_status` field takes `private`, `organization` or `public`, and it applies to claude.ai only. Skills used only in Claude Code or Office have a null status, because those surfaces have no per-skill share-status concept. The field is also null while share-status reporting is not yet available for the organization.

**2. Read the group fields.** Each grouped row has `rbac_group_id`, a tagged identifier of the form `rbac_group_...` that is spelled as in the spend-limits API. When name resolution is available, `rbac_group_name` accompanies it. That name is null for a deleted group or one whose name could not be resolved, so identify groups by id. A user is attributed to every group they held at any point during each covered UTC day, which means group rows can sum above organization totals.

**3. Switch to a per-member view if needed.** Replace the grouping with `group_by[]=user_id`. Rows then include `user_id`, a tagged identifier such as `user_...`. Without that grouping, the field is not present.

**4. Check for more pages.** Grouped results paginate the same way as ungrouped ones. The top-level `next_page` field holds an opaque cursor for the next page, and it is null once no more results remain. A report is complete only after a response whose `next_page` is null.